# Questions from Developers Starting with MCP

**Is the Model Context Protocol (MCP) only a specification?**
No. The MCP Specification, which outlines implementation requirements for clients and servers, is one of four projects. The other three are the MCP SDKs for different programming languages, the MCP development tools, and the MCP Reference Server Implementations.

**Where can I find reference implementations of MCP servers?**
They are in the repository at github.com/modelcontextprotocol/servers.

**What is the MCP Inspector?**
The Inspector belongs to the MCP development tools, the group of tools meant for developing MCP servers and clients. Its repository is github.com/modelcontextprotocol/inspector.

**How is the protocol itself organized?**
It consists of a data layer and a transport layer. The data layer is conceptually the inner one, and the transport layer is the outer one.

**Which of the two deserves my attention first?**
For most developers the data layer protocol is likely the more useful part to learn. It describes how MCP servers provide context to an AI application. The reason for this priority is that the MCP SDKs abstract away many concerns, so a developer who uses an SDK has fewer of them to handle directly.

**Do I have to implement the specification myself?**
The SDKs already implement MCP for their programming languages. A developer writing a server or client can build on the SDK for the chosen language and consult that SDK's documentation for specific implementation details.